Overnight seems the ideal time to hunt for speedups in a meeting-minutes summarizer, but its maintainer wants the project folder untouched when she wakes up.

An unattended search with `/claude-api latency-optimize` works that way. While the user is away, the files of the Claude API application are left as they were. The workflow makes a copy of the project in a temporary directory that the session can already write to, then builds and times each change there. It does not create a new branch for this.

In the morning every change is waiting as a patch file, including the code that was written for timing. She chooses which patches to apply. Billed runs still need approval, so she names a budget before going to bed; it covers runs inside that amount and nothing beyond.